Systems analyst Yuki has a list of Claude project links and wants to assign cost codes to them by script, but the IDs in those links aren't what the API accepts.

For project tags (beta, Claude Enterprise plans), which label projects with an organization's codes, the Admin API uses each project's `claude_proj_` ID, not the ID in its URL. To list those IDs, she calls:

```
GET /v1/organizations/analytics/apps/chat/projects?date=YYYY-MM-DD
```

The date must be at least one day old. The call only returns projects that had chat activity on that date, so a project absent from the response may just have been quiet, and she'd try a date when people chatted in it.

This call needs the `read:analytics` scope. The organization turns on the Analytics API and adds that scope to the key, which the Primary Owner creates in Organization settings > Organization > API.